A conference organizer in Seoul is writing notes for a panel on AI adoption. He wants to quote how Anthropic's top representative in the country sees Korean companies and the role of local sellers.

KiYoung Choi, Anthropic's Representative Director of Korea, spoke to both points in the announcement of the reseller program for the Claude Partner Network. On the market, Choi said: "Companies in Korea are moving quickly from testing AI to putting it to work across their businesses."

On the partners, Choi said: "Our reseller partners know their industries and customers well, and this program gives them the training and support to help more organizations in Korea adopt Claude with confidence." In that account, the partners contribute knowledge of industries and customers, and the program supplies training and support. Korea was one of two launch countries, along with Japan.